**Shallow clones in Claude Code Action**

Claude Code Action (`anthropics/claude-code-action`) uses shallow clones, which fetch only part of a repository's history, for performance. Pull requests are cloned with `--depth=20`, the last 20 commits, and new branches with `--depth=1`, a single commit. Full history can be configured in the workflow's `actions/checkout` step, before Claude is called. The action's FAQ gives this example:

```
- uses: actions/checkout@v6
  depth: 0 # will fetch full repo history
```